Devon maintains an internal dashboard that displays diagnostic results from a Zoom integration. He wrote his parsing code from the documentation, then opened the sample project's README and found field names he had never seen.

This mismatch is recorded as report shape drift in the Probe SDK validation notes of the partner-built Zoom plugin for Claude, found in anthropics/knowledge-work-plugins. The Zoom Probe SDK docs show `basicInfo`/`supportedFeatures`, whereas the README of the `zoom/probesdk-web` sample also references `basicInfoEntries`/`featureEntries`.

Because two sets of names are in circulation, the notes recommend using an adapter layer for diagnostic report fields. An adapter layer is a piece of code that sits between the report and the rest of the app. Devon's dashboard would read from his adapter, and only the adapter would deal with the SDK's field names.